Fifty calls in a row from a gardening advice app begin with the same planting guide, yet the Claude API never reports reusing any of it. The developer added a `cache_control` marker, sees no errors, and wonders whether to add more markers.

Extra markers will not help. Prompt caching is a prefix match on the exact bytes of the rendered prompt. When `usage.cache_read_input_tokens` stays at zero across repeated requests whose prefixes ought to be identical, a silent invalidator is at work: something in the prefix changes without raising an error.

The way to find it is to capture the rendered prompt from two requests and diff the bytes. One differing byte, such as a timestamp, a reordered JSON key or a different tool in the list, invalidates the cache for every breakpoint at or after that position.